**Three attempts in, every rubric I draft for my Claude app's strategy memos misses what makes the reasoning good or bad. What now?**

When the rubric itself is hard to write, consider a human spot-check. A question like whether a legal brief demonstrates sound reasoning is the classic case, and your memos sound similar. For such outputs, a handful of examples graded by a person may be worth more than a hundred graded by a model.

Curate a small subset of cases and grade those by hand. Be clear with your team about the tradeoff: because a person has to do the grading, this approach limits how often the eval can run.